Where an automation job runs matters once an organization's Claude IP allowlist is enabled. A job that audits or edits the list must send its requests from a listed address, so the host's address has to fall inside one of the ranges. An IPv4 range doesn't cover a host's IPv6 traffic, or the reverse; each protocol needs a range of its own. These conditions apply to the Admin API's IP allowlist endpoints, which are in beta.